A backend developer at a travel startup wants one timeline showing both his app's calls and the agent's work on Anthropic's side. His plan was to match two sets of logs by timestamp in a spreadsheet.

OpenTelemetry tracing in the Claude SDK (beta, so names and attributes can change between versions) does the joining for him. In a Claude Managed Agents session, the `anthropic` Python package emits one `CLIENT` span, a timed step, for each Sessions API request. Examples are `anthropic.sessions.create`, `anthropic.sessions.events.stream` and `anthropic.sessions.events.send`. Each request carries a `traceparent` header, which the Claude API reads to attach its own spans beneath the SDK's. That pulls the API's turn spans into his application's trace.

SDK spans reach his backend through his own exporter. The API's spans, available on the Claude API only, arrive once he registers his backend as a destination in the Console.